A developer building a board game statistics site keeps an architecture page that lists how each service treats data. For the feature in which Claude runs simulations in a sandbox, she copied a row from another feature as a placeholder, and she now wants the accurate entry.

The feature is the code execution tool on Claude Platform, which lets Claude run Bash commands and handle files in server-side containers. Its data handling terms apply to `/v1/messages` requests that include the `code_execution` tool, declared like this:

```json
{"type": "code_execution_20260521", "name": "code_execution"}
```

For zero data retention (ZDR), the status is not eligible, and container data is kept for up to 30 days. For HIPAA, the status is also not eligible. Her row should record both statuses and the 30-day figure, which covers uploaded files, execution artifacts and outputs inside the container.